The Pliant connector for Claude has a feature area called Members and teams. It lets users invite members to Pliant, update members, and organize teams and budgets, all directly in Claude. Pliant is a corporate card and spend management platform, and the connector works within the user's existing Pliant permissions.